Race results for a city marathon need parsing and plotting, and the scripts will want public libraries. The event's lone programmer doesn't want to maintain a server with every dependency preinstalled.

An environment in Claude Managed Agents (beta) defines the sandbox where an agent runs. In the Python SDK, `client.beta.environments.create` takes a `name` and a `config`:

```python
from anthropic import Anthropic

client = Anthropic()

environment = client.beta.environments.create(
    name="race-results-env",
    config={
        "type": "cloud",
        "networking": {"type": "limited", "allow_package_managers": True},
    },
)

print(f"Environment ID: {environment.id}")
```

This `config` builds a cloud sandbox with `limited` networking and package managers allowed, so code inside it can reach public package registries and code hosts. The new ID comes back as `environment.id`.

The config lists no `allowed_hosts`, so web search and web fetch return no search results or pages. An agent that uses those tools needs its hosts added to that list.